**`claude_science_modal_workspace_allowlist_changed`**

An entry typed `claude_science_modal_workspace_allowlist_changed`, found in a Compliance API `ClaudeOrganizationSettingsUpdated` activity, records a change to the Modal cloud compute workspace allowlist for the standalone Claude Science desktop app. Its `current_value` and `previous_value` are arrays of the Modal workspace names that members can connect to. Null or an empty list means any workspace is allowed. Here an organization goes from allowing any workspace to allowing one, shown with a placeholder name:

```json
{
  "type": "claude_science_modal_workspace_allowlist_changed",
  "current_value": ["research-team"],
  "previous_value": null
}
```